**Two Claude Strengths in Harvey's Legal Platform, Compared**

Anthropic's case study of Harvey, a legal AI company, highlights two Claude capabilities that serve different needs. It does not name a specific Claude model version for either.

| | Long-context reasoning | Instruction following |
|---|---|---|
| Need it addresses | Legal work involving extensive documents | Guided, multi-step tasks in Harvey Workflows |
| Claim made | Statistically significant improvements on complex workflows in Harvey's evaluation | Workflows is particularly well suited to it |
| Whose claim | Harvey's evaluation and Niko Grupen | Anthropic's case study |

**Long-context reasoning.** Grupen, Harvey's Head of Applied AI, said that reasoning effectively over a maximally utilized context window, the text a model takes in at one time, is still a significant challenge. In his assessment, Claude "performs really well at upper token thresholds." This performance, along with Harvey's commitment to customer choice, led to Claude joining the platform.

**Instruction following.** Workflows converts complex legal tasks into end-to-end, interactive journeys. Users do not have to wrestle with natural-language prompts; a Harvey agent guides them, proactively requesting input, asking follow-up questions, handling the heavy lifting behind the scenes and presenting intermediate work product for review.

The lawyer stays in the loop throughout a workflow. "At every checkpoint you can step in—add, edit, delete, or reshape content—before giving it your stamp of approval," Grupen explained. After that approval, the Harvey system comes up with the final work product.